Comparing stored Security posture events with current results can turn up mismatches, and so can comparing an API response with what claude.ai shows on screen. Such a difference can be expected behavior. Some controls, and some attestations that people recorded on them, are left out of the response of the Compliance API's Security posture results endpoint. For that reason the endpoint, the Activity Feed and the Security posture page do not always show the same thing.